**During testing, one of our two Claude OAuth flows asks the user to choose an organization and the other skips that step. Why the difference?**

The contents of the request decide it. When a request carries only sign-in scopes (`openid`, `email`, `profile`, `offline_access`) and no `connection_type`, it doesn't need an organization, so the approval page doesn't ask the person to select one. That is the normal case for signing in with Claude, which is in beta.

Any other request needs one of the person's Claude organizations. A Linked billing request is an example.

A missing organization step doesn't mean that sign-in is open to everyone. The app's **Who can link** setting can still limit sign-in to members of your organization.